**Mode selection logic in Claude Code Action**

Claude Code Action decides its execution mode with three rules, listed under "How It Works" in `docs/experimental.md`:

1. When `prompt` is provided, it runs in agent mode, for automation.
2. When there is no `prompt` but @claude is mentioned, it runs in tag mode, for interaction.
3. When neither is present, it takes no action.

Agent mode is also called Automation Mode, and tag mode is also called Interactive Mode. The logic is documented among experimental features, which may change or be removed at any time.